Four types of learning resource can come back when a user states a learning goal: a short video, a live roleplay session, a hands-on project, or a structured course. The Claude marketplace plugin that searches Coursera's catalog and hands over one of these four as the right resource for the user is Learn with Coursera, which needs the Coursera connector for both the search and the delivery.